Three to six months ahead is the window Ramp has tried to build for. The reasoning is about timing: work aimed at what is available today might already be too late once it ships. This view was voiced by Ramp's CTO, Rahul Sengottuvelu, during his conversation with Boris Cherny, the creator of Claude Code at Anthropic, in the Ramp episode of the interview series Office Hours with Boris Cherny.